"One connector, two registrations" is a rule in `shared/connector-neutrality.md`, a file in Anthropic's Small Business plugin. The month-end-prep skill applies it to Xero. If an unauthorized `small-business:xero` entry sits beside the owner's own live Xero connection, Xero counts as connected, and the skill tells Claude to call the owner's entry instead. The skill's fallback path for "Xero not connected or not authorised", which works from exported reports, is taken only when no Xero entry works.